The Video SDK Flutter preflight runbook in the Zoom plugin (GitHub repository anthropics/knowledge-work-plugins) sets out a four-step lifecycle order to confirm:

1. Initialize the SDK client/context and register event listeners.
2. Generate or fetch the session token from the backend.
3. Join the session and establish media streams.
4. Handle participant, media and control events during the active session.

Listener registration therefore happens in the first step, ahead of the token and the join.